Yuki's long research calls time out, because many minutes of server-side tool work can pass before anything comes back. She needs only the finished message.

Streaming still suits her. The Claude Cookbook's agentic search loop streams Claude Messages API calls in the Python SDK (`anthropic` 0.111.0 or later) so that the read timeout applies per event rather than per response, then collects the result with `get_final_message()`. The client's read timeout is 60 minutes.

```python
client = anthropic.Anthropic(
    max_retries=20,
    timeout=anthropic.Timeout(5.0, read=3600.0, write=600.0, pool=600.0),
)
request = {
    "model": "claude-sonnet-5-5",
    "max_tokens": 64_000,
    "tools": tools,  # code_execution, web_search, web_fetch definitions
    "betas": ["compact-2026-01-12", "task-budgets-2026-03-13"],
    "thinking": {"type": "adaptive"},
    "output_config": {"effort": "max",
                      "task_budget": {"type": "tokens", "total": 3_000_000}},
    "context_management": context_management,  # compact_20260112 edit
    "messages": messages,
}
with client.beta.messages.stream(**request) as stream:
    response = stream.get_final_message()
```

The request carries `model`, `max_tokens` of 64,000, `tools`, `betas`, `thinking`, `output_config`, `context_management` and `messages`.